A fund analyst tries to reproduce a price-to-earnings multiple from a preview by dividing by next year's annual earnings estimate. His result does not match, and he wants to know which denominator was meant.

The `earnings-preview-single` skill, in the S&P Global plugin of Anthropic's `anthropics/financial-services` repository, builds its ratios from quarters. LTM (Last Twelve Months) ratios use the sum of the most recent 4 reported quarters. NTM (Next Twelve Months) ratios use the sum of the next 4 quarterly consensus mean EPS estimates, taken from `get_consensus_estimates_from_identifiers`. The skill states that the NTM figure is not a single annual figure.

To match the report's NTM P/E, he should add the four upcoming quarterly consensus mean EPS estimates and use that total. For the LTM P/E, he should add the four latest reported quarters.